**A round that cost `$0.00` or took `0.0s`**

Zero cost or zero latency in a `/claude-api hillclimb` round (claude-api skill) is not evidence that a change made the Claude app free or instant. Those columns are backed by the `usage` and `latency_s` fields on the result rows, and the absence of those fields is itself a warning sign. The same reading applies to a column that fails to move as the round's change predicts. Each case points to a bug in the eval runner.